Last year Noor handled a contract renewal for a client and archived it when it ended. The same client is back with a new renewal, and she would like to give the new file the old name.

The matter-workspace skill in the ai-governance-legal plugin, part of Anthropic's claude-for-legal repository, names each matter with a slug: lowercase words joined by hyphens, such as `acme-msa-2026`, `zenith-renewal` or `vendor-xyz-nda`. The first step of the `new <slug>` subcommand is to confirm that the slug is not already present in `matters/<slug>/` or in `matters/_archived/<slug>/`, where closed matters are kept. Suppose Noor types:

```
/ai-governance-legal:matter-workspace new zenith-renewal
```

If `matters/_archived/zenith-renewal/` exists, the slug counts as reused, and the skill tells Claude to ask her to pick a different one.